**We allow `git push` with a permission rule, but I'd love Claude Code to refuse it whenever I'm sitting on `main`. Can a mod do that, and is it enough to protect the branch?**

A mod can do it by handling `tool.check`, the event where Claude Code decides whether a call may run:

```javascript
on('tool.check', { tool: ['Bash', 'Monitor'] }, async ($, e, next) => {
  const decided = await next(e)
  if (!e.input.command?.includes('git push')) return decided
  const branch = await $.process.run(['git', 'branch', '--show-current'])
  if (branch.stdout.trim() !== 'main') return decided
  return { decision: 'deny', reason: 'Push from a branch other than main' }
})
```

On `main` it returns `deny`, even when a rule allows `git push`. Other branches and commands get the decision they would get without the mod, and so does the call if the hook throws or times out.

It isn't real branch protection. The hook matches only the command's text, so treat it as a reminder for Claude. To block pushes to `main` for everyone, protect the branch on your Git host.